**Q: We're building an internal dashboard in Go and I'd love to show activity for our organization's connectors and plugins. Is that one call or two?**

It takes two calls, since the Anthropic Go SDK gives each its own beta analytics resource. `client.Beta.Organization.Analytics.Connectors.List` calls GET /v1/organizations/analytics/connectors and returns pages of `anthropic.BetaAnalyticsConnectorActivity`. `client.Beta.Organization.Analytics.Plugins.List` calls GET /v1/organizations/analytics/plugins and returns pages of `anthropic.BetaAnalyticsPluginActivity`.

```go
// connectorQuery: anthropic.BetaOrganizationAnalyticsConnectorListParams
connectors, err := client.Beta.Organization.Analytics.Connectors.List(ctx, connectorQuery)

// pluginQuery: anthropic.BetaOrganizationAnalyticsPluginListParams
plugins, err := client.Beta.Organization.Analytics.Plugins.List(ctx, pluginQuery)
```

Each method needs its own params type, as the comments show, and both results use the `*pagination.PageCursor` page type.